**Q: I'm wiring up a flow with the Zoom plugin where a meeting search feeds into fetching that meeting's assets. My hunch is that I should let the person choose the meeting instead of auto-picking a result. Does the tool agree?**

It does. According to the tool reference in the Zoom plugin for Claude (`partner-built/zoom-plugin` in anthropics/knowledge-work-plugins), the live tool description of `get_meeting_assets` strongly prefers explicit user selection when a meeting is chosen from search results. So after `search_meetings` returns candidates from the main Zoom MCP server, show them to the user, let the user pick one, and pass that meeting's identifier as `meetingId` to `get_meeting_assets` to retrieve its summary, recording, whiteboards, Zoom Docs and related artifacts.